**Need a tool call every turn, don't care which tool. Setting?**

Set `tool_choice` in the Claude Messages API request to:

```json
{"type": "any"}
```

Claude must then call one of the tools you provided, and it selects which. A reply without a tool call is not allowed.

Check your model first, because `any` counts as forced tool use. These models return a 400 error for it regardless of thinking settings:

- Claude Fable 5.2 and 5.1
- Claude Mythos 5.2 and 5.1
- Claude Opus 5.6 and 5.5
- Claude Sonnet 5.6 and 5.5

Other models, such as Claude Opus 5, accept it with adaptive thinking but return an error with manual extended thinking (`thinking: {type: "enabled"}`). Where it is accepted, the response begins with the `tool_use` block and has no explanation or `thinking` block before it.